Thinking-block replay on Claude Haiku 5.5, where an application sends the model's earlier reasoning blocks back through the Messages API, comes with two rules. The conversation should be append-only, so `system`, `tools` and earlier `messages` stay unchanged from one request to the next. A stored conversation should also be replayed through the account that produced it rather than through a different account.